**Q: To save disk space I symlinked artifacts into my Claude hillclimb folder. Will a custom page be allowed to link them through the `ref` values?**

Symlinks fail the check. A path that comes out of the data, such as a case id or a `ref`, is itself data, so a custom eval or hillclimb page may read, inline or link it only when it is a regular file that resolves inside the flow directory (`.claude/hillclimb/<flow>/` in the standard layout).

Four forms are rejected:

- a symlink
- a path containing `..`
- an absolute path
- a URL

Run the check before the script touches the file, and apply it to plain links as well as to inlined content.